At three in the morning Yusuf's phone goes off, and his first half hour always goes to finding out what broke and which recent release caused it. He is a site reliability engineer whose team monitors with Datadog, and he would like that legwork finished before he sits down.

Anthropic reported this use, called alert triage, as a pattern among early users of Claude Code routines, which launched in research preview on April 14, 2026. It relies on an API routine, an automation that has its own endpoint and auth token and starts when a message is POSTed to it. The team points Datadog at the routine's endpoint. Claude then pulls the trace, correlates it with recent deployments and has a draft fix waiting before on-call opens the page. In that pattern Yusuf begins from a draft fix to review.